**Skill reference forms accepted by `ant apply`**

A skill reference is an entry under a Claude API agent's `skills`. In files for `ant apply` (`ant` CLI 1.30.0 or later) it can take these forms:

- a relative path or glob (wildcard path) to skill directories in the project, like `../skills/pr-summary` or `../skills/*`
- a `skill_...` ID, for a skill your files don't manage
- a GitHub URL shaped like `https://github.com/<owner>/<repo>/tree/<branch>/<dir>`

A value that fits none of these, for example `{type: anthropic, skill_id: xlsx}`, is passed to the API unchanged.